**`ant beta:memory-stores archive`**

`ant beta:memory-stores archive` retires a Claude Managed Agents memory store. The "Agents that remember" workshop (Code with Claude 2026) uses it as an optional last step after Dreaming has written a new store, passing the old store's ID, held in `$MEM`:

```bash
ant beta:memory-stores archive --memory-store-id "$MEM"
```

The Console equivalent is to go to **Memory Stores**, click the three dots on the relevant store, and choose Archive.